Personal keys are Claude API keys that belong to an individual user, and they are archived when that user is removed from the Claude Platform organization. Archiving is not reversed by a later invitation. If the same user is re-invited to the organization, the archived keys are not restored, and the user needs to create new keys in order to have working personal keys again.